**MCP tool returns audio. Just skip that block before sending the result to Claude?**

Replace it with a placeholder instead of dropping it, so the model knows that something was there. The TypeScript client in the Model Context Protocol (MCP) "Build an MCP client" tutorial (TypeScript MCP SDK 2.0.0 or higher) passes on text, supported images and text resources when it converts a tool result for the Messages API. Every other block, audio included, reaches the final `else` branch, which runs this code:

```typescript
content.push({
  type: "text",
  text: `[unsupported result type: ${block.type}]`,
});
```

`block` is the MCP content block being converted, and `content` is the array of Anthropic blocks that Claude will receive. The placeholder names the block's type, so Claude can see what kind of output the tool produced even though the output itself is not sent.